Ten complete examples of Claude Code slash commands are collected in one file for authors who want working models of everyday commands. They span Git integration, code review, testing and deployment, along with documentation generators and commands for analysis and research. The file is named simple-commands.md, and it is one of two example files in the command-development skill of the plugin-dev toolkit.